**Q: I'm new to multi-agent setups with Claude. In the fixed-team example, where does each agent find out who it is supposed to be?**

It comes from the agent's first user message. The Claude Cookbook's async multi-agent orchestration recipe (published June 8, 2026, built on the Anthropic Python SDK and `asyncio`) runs a fixed team of three agents: one lead and two helpers. A `TASKS` dict maps each agent name to a short persona task:

```python
TASKS = {
    "lead": "You are the lead. Introduce yourself to the others. Once everyone has introduced "
    "themselves, finish with a one-sentence summary of the team.",
    "helper1": "You are a backend engineer named Ada. Introduce yourself to the others, then wait "
    "for their replies.",
    "helper2": "You are a designer named Bo. Introduce yourself to the others, then wait for their "
    "replies.",
}
```

The recipe's `run_agent` function, a tool-use loop that runs one agent, receives that string as its `first_user_turn` argument, for example `first_user_turn=TASKS["lead"]`.